`request_options:` in the Anthropic Ruby SDK accepts three keys that add undocumented or extra parameters to a call on any endpoint: `extra_query`, `extra_body` and `extra_headers`. A value given there overrides a documented parameter that has the same name, so for security reasons these keys should carry trusted input data only.

```ruby
anthropic = Anthropic::Client.new
value = "example"
anthropic.messages.create(
  max_tokens: 1024,
  messages: [{role: "user", content: "Hello, Claude"}],
  model: :"claude-opus-5-6",
  request_options: {
    extra_query: {my_query_parameter: value},
    extra_body: {my_body_parameter: value},
    extra_headers: {"my-header": value}
  }
)
```